**Comments and edits in the pull request review crew: questions and answers**

The pull request review crew (`pr-review-crew` in anthropics/claude-quickstarts) is a set of Claude agents that review pull requests in GitHub Actions and file findings under names such as B2.

*Who may set a finding aside?*
Anyone whom GitHub reports as having write, maintain or admin access to the repository may do so, and that includes the pull request's author. Bots may not, and neither may people with only read or triage access.

*What does the comment look like?*
Its first line is the command and the finding's name, followed by a reason:

```
/crew dismiss B2 <reason>
```

*Why did my dismissal do nothing?*
Check three conditions. The command must start the comment's first line. The comment must not have been edited. The finding must have been filed before the comment was written.

*Can I change the reason later?*
Yes. A later comment for the same finding replaces the earlier one.

*When does it take effect?*
The dismiss job lists the finding in the crew's comment at once, with who dismissed it and why. From the crew's next run, on the next push or a retarget, the finding leaves the fix offer and stops counting toward the exit code. It stays in the comment, marked as dismissed.

*Does it reduce the approvals needed?*
No. A dismissal never lowers how many people must approve, and a reviewer still sees the finding. The dismissed name is never given to a new finding.

*Will editing the title or description trigger a new review?*
Only when the base changed or the head has no review yet. Such an edit never turns a failed crew job green: if the last review of that head failed, the edit's run fails too.